**Wanted or required: two homes for a tool request**

How strongly an application depends on a tool call determines where it asks Claude Fable 5.2 for that call. If the call is merely wanted, the request goes into the `user` turn. If the application requires it, the request moves to a mid-conversation message with `role: "system"`, provided the platform supports mid-conversation system messages. In both cases the Messages API setting stays the same, namely `tool_choice` of `{type: "auto"}`, because Claude Fable 5.2 rejects forced tool choice with a 400 error.